`DiagnosticsParam` turns on cache diagnostics, a non-beta feature, in the Claude API Java SDK. The first turn has no earlier message, so it passes a null id, and the `(String)` cast is required because the call is ambiguous without it.

```java
// first turn
.diagnostics(DiagnosticsParam.builder().previousMessageId((String) null).build())
// later turns
.diagnostics(DiagnosticsParam.builder().previousMessageId(previous.id()).build())
```

Here `previous` is the earlier response message. The block to be cached is marked with `CacheControlEphemeral`.